**Q: We manage Claude Desktop on 3P through managed configuration. Is export to another device already on, or do I need to set something?**

You need to set it. Export and import are both off by default in Claude Desktop on third-party (3P). Review what can leave and enter a device first, then set `claudeAiImport` in the managed configuration to this value:

```json
{"enabled": true, "exportEnabled": true}
```

Keep any fields that you already set in `claudeAiImport` along with these two. One existing field matters here: `allowedOrganizationUuids` turns off import from a file, and in that case you copy the user's data instead. After the settings are on, the user does the remaining export and import steps.